A university library runs an agent with many custom tools. The systems librarian recalls that links from one or two of them were deliberately left out, and she wants to find which ones.

With the Anthropic Terraform provider (public beta), she reads the agent through the `anthropic_beta_agents` data source and looks at this read-only list:

```
items.tools.agent_toolset_20260401.configs.web_fetch.url_sources.client_tool_results.except.tools
```

It names the tools whose results do not contribute URLs that the `web_fetch` tool may fetch. The list has between 1 and 128 entries, and each entry has a different name. An empty list is rejected, so "exclude nothing" is never expressed as an `except` with zero tools. The option "all", a sibling of `except` under `client_tool_results`, is the one used to leave out no tool's results.